Three complaints reach a logistics company's platform team in one afternoon. The dispatch agent won't start new sessions, someone can't attach a mapping tool server to a running session, and a check on a stored OAuth login is failing.

One setting in Claude Managed Agents (beta) explains all three. An organization admin can turn off the MCP connector, the feature that connects agents to Model Context Protocol servers, in the Claude Console. With it off, these operations fail:

- creating a session whose agent has MCP servers;
- updating a session to add an MCP server;
- validating an MCP OAuth credential in a vault, the registered collection of credentials that sessions reference by ID.

The team should ask an admin whether the connector was switched off. On Amazon Bedrock this Console setting is unavailable, so the cause there would be something else.